**How do I get the list of people in a Zoom meeting from the Windows Meeting SDK before capturing their video?**

Ask the meeting service for its participants controller, then ask that controller for the list. This is Step 3 of the raw video capture guide in the partner-built Zoom plugin, which lives in Anthropic's knowledge-work-plugins repository:

```cpp
IMeetingParticipantsController* participantsCtrl =
    meetingService->GetMeetingParticipantsController();
IList<unsigned int>* participantList = participantsCtrl->GetParticipantsList();
uint32_t userId = participantList->GetItem(0);
```

The list holds numeric user IDs. `GetCount()` tells you how many there are, and `GetItem(index)` reads one. The guide's full example checks as it goes: it logs an error and returns if the controller is null, and does the same if the list is null or its count is 0.